# Design note: one transcript model, stored as Redis keys or Postgres rows

The Claude Agent SDK for Python defines `SessionStore` as the protocol for transcript backends. Two of its reference adapters, `RedisSessionStore` and `PostgresSessionStore`, address data by the same three values: `project_key`, `session_id` and `subpath`, where a subpath identifies a subagent transcript. Both are example code and are not maintained for production.

**Redis puts the identifiers in key names.** Main entries, each one JSON, go in the list `{prefix}:{project_key}:{session_id}`, and subagent entries go in the list `{prefix}:{project_key}:{session_id}:{subpath}`. Two more keys track what exists. The set `{prefix}:{project_key}:{session_id}:__subkeys` holds the session's subpaths, and the zset `{prefix}:{project_key}:__sessions` maps each session_id to its mtime in milliseconds.

**Postgres puts them in columns,** with one row for every entry:

```sql
CREATE TABLE IF NOT EXISTS claude_session_store (
  project_key text   NOT NULL,
  session_id  text   NOT NULL,
  subpath     text   NOT NULL DEFAULT '',
  seq         bigserial,
  entry       jsonb  NOT NULL,
  mtime       bigint NOT NULL,
  PRIMARY KEY (project_key, session_id, subpath, seq)
);
```

Order within a `(project_key, session_id, subpath)` key comes from `seq`. Entries arrive through `append()`, a single multi-row `INSERT ... SELECT unnest($entries::jsonb[])`, and `load()` returns them with `SELECT entry ... ORDER BY seq`.

**Constraint across SDKs.** The empty string in `subpath` marks the main transcript here, while the TypeScript SDK's Postgres reference adapter uses `NULL` for that purpose. That adapter also defaults to the table `claude_session_entries` and records `created_at TIMESTAMPTZ` in place of the epoch-ms `mtime`. Python and TypeScript code can share one table only after both are aligned on a single schema.